Four kinds of browser state change have their own types in the Claude Messages API, and their names point to a tab being opened, a download starting, a download completing and a download failing. Three of the four thus concern downloads, and one concerns tabs. The types are listed below, and the union that holds them is `BrowserStateChange`.

```
BrowserStateChangeTabOpened
BrowserStateChangeDownloadStarted
BrowserStateChangeDownloadCompleted
BrowserStateChangeDownloadFailed
```